Spend approval is the gate in front of the first billed run when a Claude API application is being made faster. Timing a change uses real API requests that cost money, so the expected cost is stated first and the person paying has to agree to it. If approval never comes, no billed request is sent. If the spend is declined, the optimization work carries on using estimates in place of measured timings.